A travel company's research agent works on several strands of an itinerary within one session, yet the server logs show its lookups running strictly one after another. The developer wants them to overlap.

For self-hosted sandboxes in Claude Managed Agents (beta), the SDK helper `EnvironmentWorker` caps how many of a session's tool calls run simultaneously. The default cap is 1, which explains the logs. The option and the value that removes the cap are:

* Python: `max_concurrent_calls`, off with `None`.
* TypeScript: `maxConcurrentCalls`, off with `null`.
* Go: `MaxConcurrentCalls`, off with `-1`.

Above 1, calls that belong to different session threads run concurrently. His tools therefore have to be safe to call at the same time, so he first reviews a custom tool that appends to a shared file. He then sets `max_concurrent_calls` to 4 in his Python worker.